**Quick one: does Zero Data Retention cover Claude Managed Agents?**

In general it doesn't. Managed Agents, which is in beta, is not eligible for Zero Data Retention (ZDR). There is a single exception: self-hosted Managed Agents under Legacy ZDR. Running your own sandboxes is therefore only half of that exception, because the Legacy ZDR condition has to hold as well. Sessions are stateful resources, and a session's transcript stays stored until you delete it. If you no longer want a transcript to exist, you have to delete it yourself.